**`type` and `name`: the memory tool's only settings**

The memory tool of the Claude API, available on all Claude 4 and later models, lets Claude store and retrieve information in files that outlast a conversation. Its `tools` entry has exactly two fields. `type` takes `memory_20250818`, and `name` takes `memory`, the one value that is accepted there. You leave out the input schema, since Anthropic provides this tool.

```json
{"type": "memory_20250818", "name": "memory"}
```

Storage is a separate job: your application still needs a client-side handler that runs each memory command.